**Claude plugin manifest: which fields are read everywhere?**

Six fields in `.claude-plugin/plugin.json` are read by every Claude app and by Anthropic's directory: `name`, `displayName`, `version`, `description`, `author`, and `license`. The `author` value is an object with its own `name` and `url`, not a plain string.

```json
{
  "name": "expense-reports",
  "displayName": "Expense Reports",
  "version": "1.0.0",
  "description": "File, track, and approve expense reports from a conversation, using your finance system's connector and your company's approval rules.",
  "author": { "name": "Example Corp", "url": "https://example.com" },
  "license": "MIT"
}
```

This manifest identifies the plugin to the apps and to the directory. Choose `name` carefully, since it's the plugin's permanent identity and shouldn't change after release. The Claude Code manifest reference lists the other fields a plugin can contain.